Switching translation off in the Zoom Video SDK for Web uses the same method that switches it on, with the argument left out. An app that wants transcriptions in Spanish passes `LiveTranscriptionLanguage.Spanish`, imported from `@zoom/videosdk`, and it later repeats the call with empty parentheses to stop translating. According to the transcription guide in the Zoom plugin for Claude, the transcription client method for both jobs is `setTranslationLanguage()`.

```javascript
import { LiveTranscriptionLanguage } from '@zoom/videosdk';

const transcriptionClient = client.getLiveTranscriptionClient();
await transcriptionClient.setTranslationLanguage(LiveTranscriptionLanguage.Spanish);
await transcriptionClient.setTranslationLanguage();
```